**Linked billing on an invoiced account: what's different?**

Three things change, all after the testing stage, when Anthropic invoices your organization for its API usage and you don't buy prepaid credits:

1. Publishing involves no review by Anthropic, so the app is live once you publish it.
2. You don't prove a domain, and the app can be published without a homepage. The redirect URI rule is lifted too, though client authentication must be set up beforehand.
3. Edits to the live app save with no domain check, confirmation, or review.

The start is unchanged: the app begins in testing, under the usual rules for test users and spend caps. Linked billing, which lets customers link their organizations to your app so you can bill usage to them, belongs to Claude Platform OAuth, a beta service.